# Code review: a team's Claude Code setup script and runner notes

The file under review predates Claude Code 2.1.319 (November 6, 2026):

```bash
# Telemetry is off here; auto mode falls back to the built-in classifier.
export ALL_PROXY=http://proxy.example.com:8080   # TLS-inspecting proxy
# A self-paced /loop gets a fallback wakeup, so nothing to set.
# Self-hosted runner: debug logs are uploaded when a session ends.
# Self-hosted runner: checkout folder names never carry a suffix.
```

**Line 1.** The fallback was removed in 2.1.319 for setups with telemetry or feature flags off, LLM gateways included. Calls that auto mode's server-side check couldn't handle were asked about or denied. `CLAUDE_CODE_AUTO_MODE_SERVER=0` keeps the classifier in use. Bedrock, Vertex and Foundry weren't affected.

**Line 2.** With `ALL_PROXY` as the sole proxy variable, the automatic certificate repair for TLS-inspecting proxies stopped running. Use `HTTPS_PROXY` with the proxy's http:// URL.

**Line 3.** The release ended a self-paced `/loop` whenever a turn finished without rescheduling. The team relies on the fallback wakeup, so it needs `CLAUDE_CODE_LOOP_KEEPALIVE=1`.

**Line 4.** That upload was removed. A failed session's debug log remained on the runner host unless `--remove-session-state` was set.

**Line 5.** `CLAUDE_RUNNER_CHECKOUT_PATH` changed so that each repository in a session got its own folder, with `-2`, `-3` and so on appended to a name already taken.

Suggested replacement:

```bash
export CLAUDE_CODE_AUTO_MODE_SERVER=0
export HTTPS_PROXY=http://proxy.example.com:8080
export CLAUDE_CODE_LOOP_KEEPALIVE=1
```